**Q: Financial Advisors plugin for Claude: what tasks does it cover?**

Six uses are named in the Financial Advisors listing on the Claude marketplace:

1. Pre-Meeting Prep
2. Post-Meeting Follow-Up
3. Portfolio Rebalance Review
4. Estate Brief
5. Tax Brief
6. Compliance Check

Two of them bracket a client meeting, with one for getting ready and one for the follow-up. Another two produce briefs, one on estate documents and one on tax. The remaining pair are Portfolio Rebalance Review, which reviews portfolios for rebalancing, and Compliance Check, which runs compliance checks. The listing pairs each of the six with an example prompt.